**Q: My syntax checker gives Claude's output a perfect score, so that proves the code does what the task asked, right?**

It doesn't. When you evaluate a code-generating prompt on the Claude API, a code grader (a program that tries to parse the output) handles only Format and Valid Syntax. A Python function can parse cleanly and still solve the wrong problem.

The criterion you're describing is Task Following: whether the response directly addresses what was asked and is accurate. Task Following is evaluated by the model grader, where a model judges the output, and not by the code grader. Run both graders on each test case. The code grader tells you the output is well-formed, the model grader tells you it answers the request, and together they provide a comprehensive evaluation.